**Looking up the details of one file**

A developer who holds a file ID and wants information about that particular file in the Claude API sends a GET request to `/v1/files/{file_id}`, replacing `{file_id}` with the ID. What comes back is the metadata for that single file. This operation belongs to the Files API and is named Get File Metadata.